# Handover memo for the new cloud lead

Dana, here is what to know about our Anthropic links before you add AWS accounts.

Our Anthropic organization is on Claude Platform on AWS, and it creates a user profile for each end customer. Some workloads send those profiles' IDs to Amazon Bedrock. For those requests, Anthropic connects an ID to our profile only when the AWS account is linked to our organization. From an unlinked account, the programs that apply to a profile have no effect. The same would hold for a project on Claude Models on Google Cloud (Google managed).

Links normally begin under **Linked accounts** in Anthropic's Verification Portal, started by an admin or owner of the organization that creates the profiles. Most organizations go to `portal.anthropic.com`. Ours enters through the Claude Console instead:

1. Sign in from AWS using the **Admin** role.
2. Open the Grants or Programs page, platform.claude.com/settings/grants.
3. Click **Open Verification Portal**.

One kind of account doesn't begin in the portal. If we want Enterprise Frontier Safeguards or zero data retention (ZDR) for an AWS account, its link is always started from AWS, and our Anthropic account team explains how.

Treat each link as something we can't reverse ourselves, because we can't unlink. Linking can also remove access that Anthropic gave the account earlier, such as a data retention exemption. Should we expand to the Google-managed offering, note a second effect: linking a project can extend ZDR to all end customers in it once the company accepts ZDR terms.